`ZoomMtg.BreakoutRoom.moveUserToBreakoutRoom` is a Zoom Web SDK method that moves a participant between breakout rooms, the smaller groups a host can split a meeting into. It takes the destination room's ID as `targetRoomId` and the participant's ID as `userId`, along with `success` and `error` callbacks. The Breakout Rooms reference in the Zoom plugin for Claude illustrates it this way:

```javascript
ZoomMtg.BreakoutRoom.moveUserToBreakoutRoom({
  targetRoomId: 'destination-room-id',
  userId: 12345678,
  success: (response) => console.log('Moved:', response),
  error: (error) => console.error('Error:', error)
});
```